**A 400 error after upgrading to a Claude 4.6 model**

If a Claude API request worked on an earlier model but returns a 400 error on Claude 4.6 or later models or on Claude Mythos Preview, check how the conversation ends. A final assistant message that holds the opening words of an answer, written by your application for Claude to carry on from, produces that error. The technique is called prefill (a prefilled response), and those models no longer support it on the last assistant turn.